Get Session Thread on Claude Platform on AWS retrieves one thread of a Managed Agents session (beta) from a regional `aws-external-anthropic` host. The curl request is signed with AWS SigV4 using your access key ID and secret access key, and it also sends the session token and the Anthropic workspace ID as headers.

```bash
curl https://aws-external-anthropic.$AWS_REGION.api.aws/v1/sessions/$SESSION_ID/threads/$THREAD_ID \
    -H 'anthropic-version: 2026-10-21' \
    -H 'anthropic-beta: managed-agents-2026-04-01' \
    --aws-sigv4 "aws:amz:$AWS_REGION:aws-external-anthropic" \
    --user "$AWS_ACCESS_KEY_ID:$AWS_SECRET_ACCESS_KEY" \
    -H "x-amz-security-token: $AWS_SESSION_TOKEN" \
    -H "anthropic-workspace-id: $ANTHROPIC_AWS_WORKSPACE_ID"
```